The Riverside plugin, an Anthropic verified entry in the Claude marketplace for the Riverside podcast and recording platform, has four functions according to its listing. Users can browse recordings, search transcripts, manage content, and publish clips. For the publishing function, the listing names three destinations: YouTube, TikTok, and Instagram.